Readers who want detailed guidance on building RAG with embeddings, vector databases included, are sent beyond the Claude Cookbooks Voyage AI embeddings guide, whose own search example covers only six sample documents. The guide calls the fuller resource its RAG cookbook. That resource is a notebook, found at the path `third_party/Pinecone/rag_using_pinecone.ipynb`.